A retail analytics team has Claude write scripts that crunch sales data, and those scripts sometimes call other tools. The developer of the team's approval service wonders whether such nested calls slip past it. He has also assumed that every action Claude takes produces a request to his server.

His service is an AI security server for Inference hooks, the Claude Enterprise-only feature in which Anthropic sends signed requests and the server answers allow or deny. Requests that list Claude's tool calls are tool call frames. Code that Claude runs in the code execution tool can make tool calls too, and Anthropic sends those in separate tool call frames before they run, so the server gets to rule on them.

His assumption is wrong, however. Some tool calls might be left out, and a response containing only such calls produces no tool call frame. His logs therefore shouldn't be read as a complete count of tool use.